**Case study: reusing a KMS key that a team already owns for Claude CMEK**

A team on Claude Platform has a key in AWS KMS and asks whether it can become their customer-managed encryption key (CMEK), the key that Anthropic is allowed to use for their Claude data. It can. An existing key is adopted by replacing its key policy with the CMEK policy.

The engineer's first question is whether the key already protects Claude data. If it does, the standard three-statement policy is not enough, and one more statement has to be added to the replacement. This key has never been used with Claude, so the standard policy applies.

Next she checks her AWS footing. CMEK setup calls for permission to create keys and to set key policies, which are `kms:CreateKey` and `kms:PutKeyPolicy`. The account restricts AWS KMS access by IP address, so she makes sure that Anthropic's outbound IP addresses are allowed.

For the principal in the policy she uses `arn:aws:iam::915198916910:role/anthropic-cmek-client-us`, Anthropic's IAM role, copied from Anthropic's documentation. An ARN received by email or chat must never be used for this.

The workspace is a separate decision. Claude Platform requires one that retains data. The team's main workspace qualifies, but everything already in it would remain under Anthropic's key, so they follow the recommendation and create a new workspace. They also want the key confined to that workspace, which is done by listing its compartment ID. A Claude Enterprise organization would prepare differently here, by finding out which features turn off or change under CMEK.